Running a side-by-side trial for a crossword-clue generator, a developer sends identical Claude API requests to Claude Opus 4.7 and Claude Opus 5.6, changing only the model. A colleague points out that the trial is less even than it looks.

The hidden difference is the effort parameter, which steers how much a model thinks under adaptive thinking. Her requests leave it unset, so each model uses its own Claude API default:

| Default effort | Models |
| :-- | :-- |
| `high` | Claude Opus 4.7, Claude Fable 5.2 |
| `medium` | Claude Opus 5.6, Claude Sonnet 5.6, Claude Haiku 5.5 |

Her trial thus compared `high` with `medium`. Setting effort explicitly to the same value on both models removes that variable. Before adding other models to the trial, she should look up their default effort, because a model with no default value listed does not support the parameter.